Step-by-step instructions are what the owner of a landscaping franchise's Claude Enterprise organization asks for. A developer's member-management script needs a credential, and the owner has never made one.

The script takes an Enterprise Admin API key, created in claude.ai by a primary owner or an organization owner. Because an organization owner can select only Compliance API scopes, this job goes to the primary owner. The developer sends these steps:

1. Sign in to claude.ai and open https://claude.ai/admin-settings/api-access (**API** under **Organization settings**).
2. Find the **Keys** section and click **Create key**.
3. Name the key and select its scopes.
4. Click **Create**.
5. Copy the secret, which is shown in full only once.

One case adds a click: a key with the `delete:compliance_user_data` scope also requires **Confirm and create key** after **Create**.